When a shopper asks where to start, or a goal could be divided along more than one line, the outline itself is uncertain. Only then is the plan shown without products: the `present_plan` tool displays step labels and the budget split, Claude's accompanying text poses the single question that would most change the outline, and items follow on the next turn. Asking that question with no plan beside it is ruled out. This exception is defined by `planning-goals`, a shopping agent skill in Anthropic's anthropics/commerce-agents repository.